Left alone, a QA agent that explores a mobile game's menus and files bug reports will keep going for a long time. Its developer built a counter that stops the run after a fixed number of steps. The agent uses Claude Opus 4.8 through the Messages API, and an upgrade to Claude Opus 5.6 is a chance to revisit that workaround.

Task budgets are the feature to try. They are suggested for agentic work, meaning multistep jobs like this one, when migrating to Claude Opus 5.6 from Claude Opus 4.8, Opus 4.7, Opus 4.6, Opus 4.5 or Opus 4.1. Task budgets are in beta, so try them in a development environment before production runs switch. They are separate from thinking budgets, which Claude Opus 5.6 rejects and which code from Opus 4.6, 4.5 or 4.1 replaces with an effort level.